**Q: I'm new to this. How would I know whether a job should run on a schedule or whether I should just ask Claude in a chat? Does Anthropic teach that anywhere?**

Anthropic and its partner Andela address that decision in their webinar "Scheduled tasks: hand Claude the work you repeat every week," scheduled for Dec 22, 2026. Under the heading "What's worth scheduling," the session offers four quick questions. They are meant to tell a user which work to hand off to a scheduled task, meaning recurring work that Claude runs on a schedule, and which work to keep in a chat with Claude. Anthropic's page for the event gives the number of questions but does not list them.